**Programs and people in the grant-rfp-writer profile**

The organization profile of the grant-rfp-writer skill, from Anthropic's Small Business plugin, has a part for programs and a part for people. Under programs it lists each program area with the outcome data behind it: who is served, how many, over what period, and with what results. The skill asks for "Real numbers with real sources." Under people it lists key staff with their actual credentials, degrees, licenses and years of experience, and it adds board composition where funders ask for it.